**MCP connectors and desktop extensions in Claude for Life Sciences**

Model Context Protocol (MCP) connectors and desktop extensions are the two mechanisms that Claude for Life Sciences uses to connect Claude directly to leading platforms and databases. Once connected, a user queries the data in natural language, and Claude responds with source citations. PubMed and Benchling are examples of connected platforms, while 10x Genomics and ToolUniverse are available as Desktop Extensions for the Claude Desktop App.